A developer at an online language school is asked to make a Windows app that joins a video class and plays a recorded lesson where a teacher's face would normally appear. She wants to know whether a program can supply the picture and sound itself.

The Zoom plugin for Claude, kept at partner-built/zoom-plugin in the GitHub repository anthropics/knowledge-work-plugins, covers this in its Windows Meeting SDK skill. The example file `send-raw-data.md` shows how custom video and audio are sent into a Zoom meeting as a virtual camera or virtual microphone, meaning software that takes the place of the device. It lists five uses: streaming pre-recorded video files, AI-generated video or audio, custom video effects, screen capture injection, and audio playback into meetings. Her recorded lesson matches the first use, and its soundtrack matches the last.